**My Claude API call succeeded but the content is empty. How do I tell whether it was refused?**

Check `stop_reason`. The Claude Messages API reports a refusal, meaning a request that a safety classifier declined, as a normal HTTP 200 response whose `stop_reason` is `"refusal"`. Error handling based on status codes won't catch it.

Don't infer a refusal from the other fields. `content` is empty only when the refusal comes before any output, and it holds partial blocks when the refusal comes midway. The `category` and `explanation` fields inside `stop_details` can both be `null` on a real refusal. The one dependable test is:

```
stop_reason == "refusal"
```